**Decision guide: does Pyvar Alm cover a given balance-sheet task?**

An analyst considering the Pyvar Alm plugin can check a task against what its Claude marketplace listing names.

1. **Is the task a simulation of income or value?** The listing includes simulation of NII (net interest income) and of EVE (economic value of equity).
2. **Does it involve the Basel rate shocks?** The six BCBS IRRBB shocks are listed, meaning the Basel Committee on Banking Supervision's shocks for interest rate risk in the banking book.
3. **Is it a gap calculation?** Both duration gap and repricing gap appear among the functions.
4. **Does it concern deposits or early repayment?** The listing names non-maturity deposit (NMD) models and prepayment models.
5. **Is it about funds transfer pricing?** FTP is the final item in the plugin's tagline.

A yes to any of these questions points to the same component, because Pyvar Alm contains a single skill, `pyvar-alm`. Its listing on claude.com describes it as running pyvar's 33 functions for ALM (asset-liability management) and balance-sheet work, and says that they run on the live pyvar.com API. An analyst who needs a duration gap and an EVE simulation, for example, would be using two listed capabilities of that one skill.